During an outage, support lead Rafael was working with Claude in a Slack thread about customer replies, while the real updates were landing in a separate public incident channel. His habit was to tell Claude explicitly to keep an eye on that other channel. Claude Tag, through which Claude works in Slack, changed this in the Claude Code 2.1.273 release of September 15, 2026. Claude began watching related public channels on its own, for example an incident channel that a conversation depends on, instead of only when someone asked. The change was stated for public channels, so Rafael's public incident channel was the kind of place Claude could start watching without his prompt.